After a hardening pass, an esports-statistics agent now runs under a new unprivileged account called `statsbot`. Jobs that need the agent's saved team profiles have failed ever since, and two phrases appear in the log: `cannot create the memory store's folder` and `the worker host must make this mount path writable`.

In Claude Managed Agents (beta), a self-hosted worker places memory store directories under `/mnt/memory`. These messages mean that the user the worker runs as cannot create directories there. Create the path and hand ownership to that user:

```bash
mkdir /mnt/memory
chown statsbot /mnt/memory
```

This fix does not apply on macOS, which has separate host preparation steps to follow instead. A session left idle by the failed mount can then be queued again with a `user.interrupt` event.